**So once `/apollo:sequence-load` finishes, I have to log in to Apollo to find out who got added and what it cost?**

No, the skill reports that in the conversation. After enrollment, the `sequence-load` skill in the Apollo plugin for Claude Code and Cowork has Claude show a summary headed "Sequence loaded successfully". It lists four fields: the name of the outreach sequence, the number of contacts added, the email address the sequence is sending from, and the number of credits used. Below that is a table of the enrolled contacts with each person's name, title, company and email.